Debugging calls made with the Anthropic TypeScript SDK often starts with adjusting log verbosity. The output is meant solely as a debugging aid, and what it says and how it looks may differ from one release to the next. You can pick the level outside the code by setting the environment variable `ANTHROPIC_LOG`. You can also pick it in code with `new Anthropic({ logLevel: "debug" })`, and that `logLevel` option takes precedence over the variable.